**Q: I count tokens in my eval harness by working from the string length. That's close enough for comparing costs between models, right?**

No, not according to the audit checklist in Anthropic's eval-audit-and-sweep skill, part of the "Picking the Right Model" workshop materials. It says that estimating token counts from string length is routinely off by enough to reverse a cost comparison, so the model that looks cheaper may be the more expensive one. The checklist wants the real numbers recorded for every trial from the usage block of the API response: input tokens, output tokens and, where the API exposes them, cache-read and cache-write tokens.